**I saw "Verified" next to the Google Ads Optimizer plugin in the Claude marketplace. I assume that means Anthropic built it?**

No, Anthropic is not the maker. Google Ads Optimizer - Automations.app is made by Automations.app, and Verified is the developer tier shown on its Claude marketplace listing. The marketplace explains the label this way: "Verified plugins come from developers whose identity Anthropic has verified." The label is therefore a statement about the developer's identity. For this Google Ads plugin, Automations.app is the developer, and Anthropic is the party that verified who the developer is.